Elena coordinates a physiotherapy clinic whose GoHighLevel bot answers questions politely but can't do anything. Patients ask for a slot on Thursday, get a friendly reply, and still have to phone the desk. She wants the bot to book the visit, and to pass the conversation to staff when needed.

What the bot lacks is an action. The `set-agent-actions` skill, part of MakeBox's AI Agents for GoHighLevel plugin for Claude, gives a GoHighLevel AI agent one. The examples in the skill's description are booking appointments, handing over to a person, transferring a call, starting a workflow, sending a text and automatic follow-ups.

Two of those match Elena's needs: booking appointments and handing over to a person. The same skill also changes an action that the agent already has, so she can return to it if the handover needs adjusting later.